**Hourly, Daily, Weekdays and Weekly presets**

Hourly, Daily, Weekdays and Weekly are the preset schedules for a local scheduled task in Claude Code Desktop, which is a task that starts a new session on your machine automatically.

* **Hourly** runs the task every hour.
* **Daily** runs it every day at a time you pick, in local time.
* **Weekdays** behaves like Daily except that it skips Saturday and Sunday.
* **Weekly** presents both a time picker and a day picker.